**One claude.ai setting also governs transcripts from users' machines**

The custom conversation retention period in claude.ai reaches beyond chats. Set on the Data and privacy page under **Organization settings**, a finite period also determines how long the Compliance API stores records of sessions run on users' machines, such as Cowork and Claude Code sessions. Without a finite period, storage lasts 6 years. These records are called local session transcripts. Separate rules apply when zero data retention is in effect (no capture) or HIPAA readiness is enabled (30 days).